**Question from an IT lead:** What's the "file check" option I keep hearing about for Claude Enterprise? We're on the HIPAA-ready plan, if that matters.

**Answer:** It matters, because organizations on a HIPAA-ready Enterprise plan can't use file checks. A file check is part of Inference hooks. When a member uploads a covered file on claude.ai, Anthropic sends the file's details to an AI security server that your organization runs, and that server allows or denies the upload before the file is stored or reaches Claude. The feature is in beta for Claude Enterprise organizations. HIPAA-ready plans are one example of the exclusions, so being on Claude Enterprise doesn't by itself mean that an organization can use it.